Comments on the Security posture page in claude.ai are displayed the same way to every member who can see the page, because role does not change which ones appear. A member with **Can view** or **Can manage**, the custom role settings for the page, reads comments that other members saved and comments saved before that member got access. The set includes "reasons", which are comments on an accepted risk for an automatic control or an information-only control.